Her chief technology officer asks Nadia, a platform engineer, how much smaller the exposed part of their API server would get, and "significantly" won't do as an answer. The Default Attack Surface Reduction stage of the attack-surface-analysis skill in the Claude Security plugin for Claude Code is not done until results are measured. Its checklist requires the lines of code that the gates (patches restricting reachable, unused code) would make unreachable, both absolute and as a percentage of core. "Core" must be defined, since the skill calls the percentage meaningless otherwise. It also requires the entry points the gates would close out of the total, and per-candidate axis movement, such as default-reachable to explicit opt-in. The pin from the starting instructions, which every reachability claim is relative to, is recorded with the results. The gates themselves remain unverified.